Adding one person to a Kit email audience from Claude, or enrolling that person somewhere, is covered by individual subscriber tools. To place a subscriber in a sequence, the tool is `add_subscriber_to_sequence`; to place one on a form, it is `add_subscriber_to_form`; and to make the subscriber record, it is `create_subscriber`. All three belong to the Kit MCP, the Claude marketplace listing from the creator email marketing service Kit.